No API key and no integration are needed to let Claude sort a Google Drive from the browser. What is needed is a paid Claude subscription and an active Google Drive login in Chrome, in place before the task begins, because Claude works through that existing session. The product that works this way is the Claude in Chrome extension, which is open to every paid subscriber.